**Question:** I'm new to Office add-ins. How do I check the manifest file I generated for the Claude add-in, and does a passing check mean Microsoft 365 will accept it?

**Answer:** Validate the manifest produced by the claude-for-msft-365-install plugin with this command:

```bash
npx --yes office-addin-manifest validate manifest.xml
```

Passing validation does not guarantee a successful deployment, since Microsoft 365 Admin Center can still reject or ignore the upload. When that happens, identify the symptom, edit `manifest.xml` directly with the fix that matches it, and then re-validate by running the same command again. Known symptoms include the message "An add-in with this ID already exists" and a re-upload that is accepted while nothing changes.